Webinar participants have their own QoS Summary endpoint in Zoom, separate from the one for meetings. An integration that needs this list calls the path below on the base URL `https://api.zoom.us/v2`:

```
GET /metrics/webinars/{webinarId}/participants/qos_summary
```

The Zoom plugin for Claude, in the anthropics/knowledge-work-plugins repository, lists it in its Zoom QSS API inventory under the Dashboards tag, with the operation ID `dashboardWebinarParticipantsQOSSummary`.